Tomasz is writing a Model Context Protocol (MCP) tool that tags photos for a stock image library. He heard that MCP's schema rules were relaxed, so he plans to declare that his tool's arguments are a bare list of tag strings.

That plan does not fit the design. Under MCP proposal SEP-2106 (created 2026-01-06, status Final), `inputSchema`, the JSON Schema describing a tool's arguments, still requires `type: "object"`, because tool arguments are always objects. What changed is that `inputSchema` accepts any additional JSON Schema properties next to that type. Tomasz keeps the object and puts his list inside a property:

```json
{
  "type": "object",
  "properties": {
    "tags": { "type": "array", "items": { "type": "string" } }
  },
  "required": ["tags"]
}
```

SEP-2106 records the design as accepted; the current MCP specification and its changelog hold the authoritative requirements.